Claude Code hooks are user-defined shell commands that run at specific points in the Claude Code lifecycle. A hook script exchanges information with Claude Code over four channels: stdin, stdout, stderr, and its exit code. When an event fires, Claude Code sends JSON describing that event to the script's stdin. The script reads the data, does whatever work it was written for, and then signals the next step by writing to stdout or stderr and exiting with a specific code.